A team that gets too many nits on its pull requests, sees comments on generated files, or wants one of its own rules checked can change what gets flagged by writing instructions into a file and committing that file to the repository. Claude Code's Code Review takes such instructions from `REVIEW.md` and from `CLAUDE.md`, and it reads `AGENTS.md` files as well.